Worried that a cut-price research subscription might be a stripped-down version, a lab manager in a genomics group lists what her PI needs: shared workspaces, access to research databases, and one bill for everyone.

Anthropic's Claude Team plan for scientists includes everything in Claude Team. That covers shared projects, file creation, and built-in plugins for research databases. It covers Claude Science, Anthropic's workbench that runs analyses, searches databases and traces steps from data wrangling to publication, along with Claude Code and Cowork. On the administrative side it provides single sign-on (SSO) plus central billing and administration.

Each item on her list is therefore part of the plan. The minimum purchase is 1 seat, so the PI could begin alone before adding the rest of the group.